A sprint whose goal will not fit in a single sentence is unfocused, and a team should therefore set one clear goal for it. That reasoning is the second tip in the `/sprint-planning` skill, a skill for scoping work, estimating capacity and setting goals that Anthropic publishes in the product-management plugin of the anthropics/knowledge-work-plugins GitHub repository.